Ingrid, a Rust programmer, returns a source file's full text from her MCP tool. She wants to note who it is for, how much it matters and when it changed, and her first draft tucked those notes in beside the file's text.

In the Model Context Protocol (MCP) schema, version 2026-07-28, an `EmbeddedResource` (resource contents placed inside a prompt or tool call result) keeps `annotations` at the top level, as a sibling of `resource`. The inner object holds the `uri`, `mimeType` and `text`.

```json
{
  "type": "resource",
  "resource": {
    "uri": "file:///project/src/main.rs",
    "mimeType": "text/x-rust",
    "text": "fn main() {\n    println!(\"Hello world!\");\n}"
  },
  "annotations": {
    "audience": ["user", "assistant"],
    "priority": 0.7,
    "lastModified": "2025-05-03T14:30:00Z"
  }
}
```

Here `audience` lists both readers, `priority` sits between 0 (least important) and 1 (most important), and `lastModified` is an ISO 8601 string.